A developer can try the **How do you want to sign in?** dialog box for an MCP connector while the OAuth app is still in testing. During that period, the Claude button on the login page stays hidden from everyone except test users. The sign-in changes need to be deployed to the authorization server used by the listing. For the signing in with Claude beta, the path in the Claude Console runs from **OAuth apps** to the app's **Settings** tab, then to the connector under **Connectors**, and ends at **Test sign-in**.